Inscribe, a maker of Claude-powered AI Risk Agents, set out to address a problem that Anthropic's case study describes in two parts. Fraud tactics are growing more sophisticated as digital transactions surge. At the same time, manual review, once a reliable safeguard, now creates bottlenecks that hinder growth and customer satisfaction. Inscribe saw this pain point especially among emerging fintechs and digital-first banks.